**Four questions about noticing a new CA on a Claude Enterprise MCP tunnel**

Anthropic checks the server certificate of a tunnel's proxy against the tunnel's certificate authority (CA) certificates that aren't revoked or expired. An attacker with both a connect token and a setup token can add a CA of their own and run a proxy that Anthropic trusts, so administrators need to know how an added CA comes to light.

*Will someone get an email when a CA is added?*
No. Anthropic doesn't email anyone about a CA change. Spotting a CA that the organization didn't add is the organization's job.

*Where does an added CA show up?*
It shows up on the tunnel's page under **Organization settings > Tunnels** (`https://claude.ai/admin-settings/tunnels`). It also shows up in the Compliance API, provided that the API is turned on. Both records are delivered through Anthropic's content delivery network (CDN).

*Which Compliance API activities concern CAs?*
`tunnel_certificate_added` reports that a CA was added, and `tunnel_certificate_revoked` reports that one was revoked. Three more activities deserve alerts: `tunnel_token_minted` and `tunnel_token_revoked` cover the creation and revocation of connect tokens and setup tokens, and `tunnel_archived` covers the archiving of a tunnel. Alerts aren't sufficient by themselves, so the tunnel's CAs also need a direct check after setup and on a schedule.

*Does revoking a token remove the CA that it added?*
It doesn't. Trust in the CA outlasts the token. Anthropic keeps accepting the CA until an Owner (an Owner or Primary Owner of the organization) revokes that CA.